**Some fields in Claude request examples get bare literals and others get wrapped in `anthropic.Int(...)`. What decides it?**

It depends on whether the property is required. In Anthropic Go SDK request structs, a required property takes a plain Go value. Most optional primitives have the type `param.Opt[T]`, and you set those with a constructor such as `anthropic.String(string)` or `anthropic.Int(int64)`. With illustrative types:

```go
p := anthropic.ExampleParams{
	ID:   "id_xxx",                // required
	Name: anthropic.String("..."), // optional
	Point: anthropic.Point{
		X: 0,                // required, serializes as 0
		Y: anthropic.Int(1), // optional, serializes as 1
	},
}
```

You don't have to fill in every optional field. Any non-required field that you leave out of the literal is not serialized into the request.